**Is there a PayPal plugin for Claude, and what is it for?**

Yes. The Claude plugin marketplace on claude.com lists a plugin named PayPal, described there as a "PayPal development plugin for Claude." It is used to integrate payments, subscriptions, invoices, disputes and more, using PayPal's APIs and PayPal's MCP server.

The plugin bundles several parts: a PayPal Sandbox connector, two skills named paypal-best-practices and paypal-routing, five slash commands, and a PreToolUse component that runs before a tool call. Its listing is at https://claude.com/marketplace/plugins/paypal and has an Add to Claude link.